**Removing a Claude skill version with a gcloud access token**

The output of `gcloud auth application-default print-access-token`, sent as a bearer token, authenticates a request to delete a version of a Claude skill at `claude.googleapis.com`. The project and the workspace both go into the URL path, ahead of `/invoke/v1/skills/$SKILL_ID/versions/$VERSION`:

```bash
curl https://claude.googleapis.com/v1/projects/$ANTHROPIC_GOOGLE_CLOUD_PROJECT/locations/global/workspaces/$ANTHROPIC_GOOGLE_CLOUD_WORKSPACE_ID/invoke/v1/skills/$SKILL_ID/versions/$VERSION -X DELETE -H 'anthropic-version: 2026-10-21' -H "Authorization: Bearer $(gcloud auth application-default print-access-token)"
```

That command is the Claude API's Delete Skill Version endpoint as called on Google Cloud (Anthropic managed).